**I added my Azure Key Vault key in the Claude Console. How can I tell whether the connection works before I put a workspace on it?**

Use the **Verify** check. On Claude Platform, open the **Encryption keys** list on the Data retention page and click **Verify** next to the customer-managed encryption key (CMEK) you added. A passing check displays **Connected**, and a failing one displays **Connection failed**.

One known cause of failure is a key that lacks the organization tag, `anthropic-org-<ORGANIZATION_UUID>=true`, where the placeholder is your Anthropic organization ID in lowercase. Verification comes before attaching the key to a workspace, and attaching can't be undone.